**What format does `Data` expect on `anthropic.Base64PDFSourceParam`? I assumed the Go SDK encodes the file for me.**

The encoding step is yours. In the Anthropic Go SDK, `Data` on `Base64PDFSourceParam` holds a base64 string, not the raw bytes of the PDF. Go's standard encoder produces that string:

```go
b64 := base64.StdEncoding.EncodeToString(pdfBytes)

doc := anthropic.NewDocumentBlock(anthropic.Base64PDFSourceParam{Data: b64})
```

Here `pdfBytes` is the content of your PDF file, and `doc` is a document block that goes into a user message for the Claude API. What gets filled in automatically is `MediaType` and `Type`, which may be where the assumption came from. If the PDF is available at a URL, `anthropic.URLPDFSourceParam{URL: "https://..."}` is another source that the same helper accepts.